**Getting a reproducible literature query from Claude**

An exact query that can be reproduced or cited is what Claude delivers at the end of a systematic literature search with one marketplace connector. Before that handover, Claude drafts the query, looks at a preview of how many results it returns along with a sample, and tightens it. The connector that works this way is OpenAlex, and the query is written in OQL, OpenAlex's query language.